Tickets saying "I can't get in with my company login" reach Rosa's help desk at a hotel group, and she cannot tell whether people failed or never began.

The Claude Compliance API records single sign-on (SSO) in three activity types. `sso_login_initiated` means a user started an SSO sign-in flow, `sso_login_succeeded` means a user signed in successfully with SSO, and `sso_login_failed` means an SSO attempt failed.

```
GET /v1/compliance/activities?activity_types[]=sso_login_initiated&activity_types[]=sso_login_succeeded&activity_types[]=sso_login_failed
```

All three have `idp_connection_id`, an optional, nullable field identifying the identity provider connection involved, so Rosa can group entries by connection where it is set. Some sign-in and failed sign-in activities apply to several organizations and are copied to each one. A key restricted to one organization returns that organization's copies, while a parent organization key never returns copies.